**First thing to check when chat history vanishes on a PC**

When a Windows user reports that their Claude Office add-in chats have vanished, one possible cause requires no recovery work, and the claude-for-msft-365-install plugin's export-data guide therefore recommends looking at it before anything else. The question is which Office account is signed in. Each account has its own storage folder, so chats made under one account are not shown while Office uses another. If a mismatch is the cause, returning to the account that created the chats makes them reappear without any files being copied.